A product manager at a freight company wants Claude to tag incoming shipment emails. She has read three published model comparisons, and a colleague swears by a fourth option, so she still can't decide.

None of those comparisons can settle it. Claude's models really do differ in capability, speed, and cost, but no published comparison has ever seen her tagging prompt, so none can say how a model will do on her task.

What fits here is an eval: a set of cases, each an input with the answer she expects, run on every candidate Claude model. She measures how often each model tags her emails correctly. Only after she has those scores does she look at what each model costs. The order matters, because a model that isn't accurate enough for the job is useless at any price.